A chief technology officer runs products on several clouds and has a small team. He wants to know where he can offer clients Anthropic's no-retention option, and whether outside help is available for the rollout.

As of Anthropic's December 17, 2026 announcement, zero data retention with Enterprise Frontier Safeguards (EFS ZDR) could be offered to eligible customers in public beta on four platforms: the native Claude Platform, Claude Platform on AWS, Amazon Bedrock, and Claude on Google Cloud. Anthropic described support for Microsoft Foundry as coming soon, so a product running there was not covered at launch.

For outside help, EFS can also be deployed through consulting partners like Accenture, KPMG, and PwC. A team doing the work itself can read Anthropic's developer docs to learn how to set up EFS and the security whitepaper for how the architecture works.